The puzzle editor at a crossword publisher keeps sending the developer ideas for making their Claude API clue generator cheaper, and each one arrives with "can we just test it?"

Testing has a price. An eval cycle means running the changed setup against the project's quality tests, and every run that exercises the model spends real API money as well as working time. So each idea, or lever, first gets a savings ceiling: an estimate of the most it could save. A lever earns an eval cycle when two conditions hold. Its ceiling must be more than a small fraction of the bill, and it must be large enough to repay the runs and effort of validating it. The developer should expect to turn down most of the editor's list, since on any given workload most levers do not earn a place.